`CLAUDE_CODE_AUTO_MODE_SERVER` is a temporary Claude Code setting that may be removed in a later release. Its value `0` can turn off the server-side checks used by auto mode. After your gateway has been set up to pass those checks through, remove `CLAUDE_CODE_AUTO_MODE_SERVER=0` if you had set it. New sessions then go back to using the server's checks.